**Briefing: Anthropic's webinar on the Claude 5.5 family**

"Building with the Claude 5.5 Family: Choosing the Right Model and Getting More from Every Token" is an on-demand webinar from Anthropic. It deals with two practical questions: how to choose between Claude Opus 5.5 and Claude Sonnet 5.5, and how to lower cost per task. Anthropic frames the pairing by saying that Sonnet 5.5 "joins Opus 5.5 on the Claude Platform as a faster, lower-cost complement."

The session has two parts, each led by a different team.

In the first part, Anthropic's research team explains how the 5.5 models were built and what testing found. It also addresses which tasks to run on Opus 5.5 and which on Sonnet 5.5, separating the workloads that still gain the most from frontier intelligence from those that are ready to run faster and cheaper.

The Applied AI team then puts the material into practice. It shows how to build an eval suite, meaning a set of tests for judging a model's output, from one's own tasks. The suite has three uses in the session: picking the right model, hill-climbing on quality (improving results step by step against the tests), and being reused as new Claude models ship.

Two speakers are featured. Lucas Gonzalez is a Research Product Manager at Anthropic, and Ben Lehrburger is a Member of Technical Staff in Applied AI at Anthropic.